`scope` is a field of the `BetaSpendLimit` object, a cap on metered spend that the Claude API's beta Get Spend Limit endpoint returns. In the example response, `scope` is a nested object with its own `type` field. A limit scoped to a user sets that `type` to `"user"` and adds a `user_id`:

```json
{
  "scope": {
    "type": "user",
    "user_id": "user_01WxYzAbCdEfGhJkMnPqRsTu"
  }
}
```